Priya maintains a dozen small repositories for a design agency. She wants limits on where Claude's shell commands can write in all of them, and she is tired of switching the limits on again in each folder.

Claude Code's Bash sandboxing limits where Claude's shell commands can write and which websites and servers they can connect to. The `/sandbox` command turns it on for a single project. To cover her projects together, Priya adds this to her user settings file, `~/.claude/settings.json`:

```json
{
  "sandbox": {
    "enabled": true
  }
}
```

She can also ask Claude to make the edit for her. On macOS there is nothing to install. Linux and WSL2 need bubblewrap and socat, and Windows users run Claude Code in WSL2. Bash sandboxing isn't a security boundary.